`create_assessment`, `edit_assessment` and `get_assessment` are the three assessment tools in Collibra's MCP server. That server connects AI assistants to an organization's enterprise data intelligence platform and is listed in the Claude marketplace as the Collibra plugin. All three names appear in the listing's set of 24 tools, alongside tools for assets, lineage and data contracts.